Claude Managed Agents is a suite of APIs for building production-ready agents. The developer who uses it defines three things: the tools, the environments and the success criteria. Claude Academy introduces it in "What is Claude Managed Agents?" and presents it, within the collection on human-agent teams, as the way to build your own multiplayer agent.